**Finding Plugins created within a time window**

To retrieve only the Plugins created during March 2026, a Claude Enterprise organization (without HIPAA readiness enabled) sends a lower and an upper bound together, both written as RFC 3339 timestamps:

```bash
curl -g 'https://api.anthropic.com/v1/organizations/plugins?created_at[gte]=2026-03-01T00:00:00Z&created_at[lt]=2026-04-01T00:00:00Z' \
    -H 'anthropic-version: 2026-10-21' \
    -H "Authorization: Bearer $ANTHROPIC_API_KEY"
```

The Claude API's List Plugins endpoint, `GET /v1/organizations/plugins`, offers four such combinable and optional bounds: `created_at[gt]`, `created_at[gte]`, `created_at[lt]` and `created_at[lte]`.